`inferenceFoundryTenantId` and `inferenceFoundryClientId` are string MDM (mobile device management) keys that Claude Desktop v1.9255.0 (2026-05-26) added to its managed configuration. The first carries the Entra ID tenant ID, and the second carries the Entra ID client ID. In JSON for local-file or bootstrap remote configuration, the Foundry prefix disappears and the paths are `inference.credential.tenantId` and `inference.credential.clientId`.

```json
{
  "inference": {
    "credential": {
      "tenantId": "<string>",
      "clientId": "<string>"
    }
  }
}
```